Before writing a single line, Tobias, an event planner, wants to know what he should have settled about the Claude skill he has in mind for vendor follow-ups. He tends to dive in and discover gaps halfway through.

The quick checklist in Anthropic's Complete Guide to Building Skills for Claude opens with a "Before you start" stage of four items:

- Identify 2-3 concrete use cases.
- Identify the tools needed, whether built-in or MCP.
- Review the guide and example skills.
- Plan the folder structure.

The checklist as a whole exists to validate a skill before and after upload. For a faster start, the guide suggests using the skill-creator skill, which can generate skills from descriptions, to produce a first draft, and then running through the checklist to make sure nothing was missed. Tobias writes down three follow-up situations, notes the tools each needs, and sketches his folders.